**Q: I've just been made a maintainer of the QuickDesign CLI. How does a new version get to npm, and can I rehearse it first?**

QuickDesign CLI releases are automated by GitHub Actions in `.github/workflows/publish.yml`, where a tag push to `main` triggers `npm publish`. You bump the version and push the tags, and CI runs the build and publish. The last command below performs a dry run.

```bash
npm version patch        # or: minor / major
git push --follow-tags

gh workflow run publish.yml -f dry_run=true
```

Before publishing, the workflow verifies that the git tag matches `package.json#version`. A `v0.1.2` tag with `package.json: 0.1.1` fails loudly rather than mis-tagging the release.